**Q: I'm new to Zoom OAuth. If my app only reads my own profile and meetings and schedules meetings for me, which scopes do I ask for?**

A scope is a named permission carried by an access token. The authorization-patterns reference in the partner-built `zoom-plugin` of the anthropics/knowledge-work-plugins repository lists two scopes for each of these operations: one for user-level OAuth and one admin scope for Server-to-Server (S2S) use.

| Operation | User scope | Admin scope (S2S) |
|---|---|---|
| Get own user info | `user:read` | `user:read:admin` |
| Get own meetings | `meeting:read` | `meeting:read:admin` |
| Create meeting for self | `meeting:write` | `meeting:write:admin` |

An app that uses user-level OAuth for those three tasks needs `user:read`, `meeting:read` and `meeting:write`. A Server-to-Server app uses the `:admin` versions of the same three.